Some schemas never exist as a class or type in application code. One may be loaded from a file, another taken from an OpenAPI spec, and a third built by the program while it runs. To have Claude's response follow such a schema, send it as plain JSON with the request. This approach is known as using a raw JSON schema with Claude Platform's structured outputs feature.